A warehouse inventory assistant on Claude Fable 5.2 sends small background pings during idle stretches. Occasionally one times out, and the following ping is billed as if the whole prompt were new.

These pings are prompt-cache keep-alive requests, sent with `max_tokens: 0` every 4 minutes to refresh the 5-minute cache, and losing one can let the cache expire. Anthropic saw this on Claude Fable 5.2. Its test client waited 30 seconds and did not retry, and it gave up on 3 of 886 keep-alive requests, all in the tests with 45-minute pauses. Each time, the cache expired and the next keep-alive request wrote the prefix again.

Counting the two affected sessions lifted the 45-minute keep-alive mean from $0.65 to $0.73 per 5-issue session, $0.20 above the 1-hour cache. For idle stretches that long, the 1-hour cache was cheaper even without losses.